Automatic output spilling in Claude Managed Agents, introduced on May 19, 2026, dealt with tool results that were very large. It covered outputs from `agent_toolset` and from MCP tools alike. Once an output exceeded 100k characters, which is about 25k tokens, the platform wrote it to a file in the sandbox. The model then received a truncated preview along with the file path, and it could read the full content from that location.